**Empty response, then the job finishes**

The application tells Claude that job 12 has started, Claude returns an empty response, the application drops it, and the tests complete. Appending the outcome to the "still running" text passes the Claude API's checks, yet that leftover text can lead Claude to call `wait` without reporting anything. The better edit removes the async call's first running result and puts the final result alone in its place, still naming the job:

```text
Job 12: 227 passed, 1 failed: test_login
```